A freelance politics reporter is writing about how bettors see an upcoming vote. She has heard that a few very large bets can stand out in these markets, and she wants to know who is placing them without scrolling through two trading sites by hand.

Polywhaler, a plugin listed in the Claude marketplace, is built for this kind of research. It tracks the large trades behind prediction markets, which it calls whale trades. Once she adds the plugin to Claude and connects it, Claude can look up whale trades on both Polymarket and Kalshi, see which wallets placed them, and read Polywhaler's own analysis of that flow. She can then ask in conversation for the biggest recent trades in a market and follow up on the wallets involved. Connecting requires a Polywhaler account on the Quant plan.